The arithmetic looked safe. A ski resort's trail-report assistant sat nearly idle all summer, and its developer had confirmed that opening-day volume would stay below the organization's Claude API rate limits. When the first snow brought every visitor to the app at once, 429 `rate_limit_error` responses appeared anyway.

Being under the rate limits does not rule out a 429. The Claude API also has ramp limits, under which a sharp increase in an organization's usage can cause a 429. A leap from almost nothing to peak traffic is that kind of increase, so the speed of growth matters as well as the total.

By default the Claude SDK retries a 429 up to two times and waits as long as a `retry-after` header says. Code that calls the API without the SDK should follow `x-should-retry` and `retry-after`, use backoff, and set a retry limit.